**Can I give Claude a URL and have its sandboxed script download the dataset, or call my backend's REST endpoint?**

No. The container used by the code execution tool has internet access completely disabled for security, and no outbound network requests are allowed. A script that Claude runs there can't download your dataset or reach your endpoint.

The same restriction covers package managers. Claude can't download or install additional packages at runtime, so only the pre-installed libraries, such as pandas, numpy and matplotlib, are available. To get data into the sandbox, upload it as a file, since the code execution tool can process uploaded files.